**Where Claude Code reads `vimInsertModeRemaps`**

`vimInsertModeRemaps`, the setting that maps a two-key INSERT-mode sequence to Escape in Claude Code's vim editor mode, is read from three places only: your user settings file (`~/.claude/settings.json`), the `--settings` flag, and managed settings. Claude Code ignores entries in a project's `.claude/settings.json` or `.claude/settings.local.json`. As a result, a checked-out repository can't remap your keystrokes.